Half a watering schedule is worse than none, as the builder of a vineyard irrigation controller learned. His Python code executed any tool call it found in a streamed Claude Opus 5.6 response, and one schedule covered only the first few rows.

A `tool_use` block in the response does not prove the call is complete. When the Claude API reports `stop_reason` `refusal`, the block may have been cut off mid-input. When it reports `max_tokens`, the input can be truncated yet still parse as a valid partial object. Read the stop reason first:

```python
tool_uses = [b for b in response.content if b.type == "tool_use"]
if response.stop_reason in ("end_turn", "refusal") or not tool_uses:
    break
if response.stop_reason == "max_tokens":
    raise RuntimeError("tool input truncated; retry with a higher max_tokens")
```

A refusal leaves nothing to run. A `max_tokens` truncation is fixed by retrying with a higher `max_tokens` value.